Two access tokens can get different results when asked to remove an admin from a Claude Console organization through the Admin API, and the difference is where each came from. The one issued by a federation rule is refused for inviting, promoting, changing or removing admins, `org:admin` scope or not. The one that works belongs to a user who is an admin, is sent from an allowlisted address if IP allowlisting is on, and was obtained by signing in with the `ant` CLI.